**The `value` attribute check for Claude Code plugin hints**

`value` is the attribute of the `<claude-code-hint />` tag that identifies, in `name@marketplace` form, the plugin a CLI is recommending. Claude Code shows the install prompt only when `value` passes three tests: Claude Code finds the plugin in its local copy of an official marketplace, the plugin isn't already installed, and no policy blocks it.